**Q: Two cosmetic gripes with Claude Code: the PR badge in the footer links to github.com but we review code in another tool, and the startup logo prints my folder path. Can either be changed?**

Both became configurable in Claude Code 2.1.119, released April 23, 2026.

For the badge, that release added the `prUrlTemplate` setting, which points the footer pull request badge at a custom code-review URL instead of github.com.

For the logo, it added the `CLAUDE_CODE_HIDE_CWD` environment variable, which hides the working directory in the startup logo.

The two are configured differently: `prUrlTemplate` is a setting, while `CLAUDE_CODE_HIDE_CWD` is an environment variable. Neither exists on versions before 2.1.119.